# A conversation between two engineers about EFS on Claude Platform on AWS

Priya and Tom work at a company that offers Enterprise Frontier Safeguards (EFS) to its customers on Claude Platform on AWS. What they discuss also holds on Claude Models on Google Cloud (Anthropic managed).

**Tom:** Our admin used the Verification Portal to accept the terms for offering EFS to customers. I want EFS for our own developers too, in the internal organization. Should I ask her to open the portal again?

**Priya:** No. On this platform the route depends on whose work EFS covers. The customer offering starts in the portal. For our own team's work in an internal organization, we contact the Anthropic account team instead of using the portal.

**Tom:** That's the same team that has to confirm we can offer EFS to customers?

**Priya:** Yes, and they give us the remaining setup steps. We also go to them if we want one user profile for the whole application, or if a customer wants its own bucket and key.

**Tom:** Then I assume the eligibility list comes from them too. I need it for customer onboarding.

**Priya:** It can. They are able to send the file, and there is a second way. The list can be downloaded with the API from a Claude Platform organization.

**Tom:** We have one of those. Any Claude Platform organization will do?

**Priya:** It has to meet two conditions. It must be approved to offer EFS, and it must have accepted the EFS terms. If ours falls short on either, ask the account team for the file.

**Tom:** I'll check both conditions, and I'll write to the team about the internal organization today.